`-config` and `-to` are the two flags passed to `check-mail`, a subcommand of the `cma-server` binary in self-hosted Claude Managed Agents. `-config` takes the settings path `/etc/cma-server/config.yaml`, and `-to` takes the address that should get the test email:

```bash
check-mail -config /etc/cma-server/config.yaml -to user@example.com
```

That fragment follows the path of the binary, which differs between Docker Compose and Kubernetes. The subcommand sends the message and says whether the SMTP server accepted it. After email setup, run it once for each recipient, changing the `-to` value every time.